**`eager_input_streaming` makes the client the validator**

`eager_input_streaming: true` is a field on a user-defined Claude API tool that applies to streamed requests. With it set, the API stops buffering that tool's parameters and therefore neither validates nor coerces them. Whatever the client assembles from the fragments is unchecked, so it has to pass validation against the tool's schema before the tool executes. One exception exists: on Claude Opus 5.6 and Claude Sonnet 5.6, a tool that also sets `strict: true` is still checked, and its input may arrive all at once at the end.